A solar installer wants an agent that works through permit paperwork for hours while its history shrinks to fit the context window, with no opt-in step. The company uses Google Cloud, and the developer has noticed two Claude offerings there.

The offerings differ on threshold compaction, the beta feature that summarizes older context automatically. Claude Models on Google Cloud (Anthropic managed) supports it through both the Messages API and Managed Agents, each in beta on select models. On Managed Agents, compaction is always on, which matches the installer's goal.

Claude Models on Google Cloud (Google managed) supports it only through the Messages API, in beta. The same holds for Microsoft Foundry (hosted on Anthropic) and Microsoft Foundry (hosted on Azure). On those three platforms, the developer opts in with a `compact_20260112` edit in `context_management.edits` and the beta header `compact-2026-01-12`.